**Our provisioning script hit a 409 conflict while setting up a Slack channel for Claude Tag. Did some of my settings get saved, and is the channel even there?**

None of your settings were saved, and the channel may or may not still be set up. Set Up Slack Channel (`POST /v1/organizations/claude_tag/slack_channels`) in the beta Claude Tag API returns HTTP 409 with `error.details.error_code` set to `slack_channel_set_up_settings_conflict` when your request set the channel up and something else then changed the channel or removed it. Nothing of `settings` was stored, so there is no partial write from your request.

Check the channel's current state before relying on it. A channel that is removed and set up again gets a new `slch_` identifier, and the old identifier keeps returning 404.